Nobody logged token usage for a hotel chain's review-reply drafter, and the manager has declined to pay for a trial run. The developer still needs a starting cost per task for the Claude API workload, so he plans to estimate it from the code. His first idea for sizing prompts is to send them to the model and see what gets billed.

The Claude API's `count_tokens` avoids that. Given a prompt or a file, it returns the number of tokens and runs no inference. He counts the system prompt, the style guide and several typical reviews, then prices those counts with rates from Anthropic's current Pricing page.

The result is labeled an estimate in his report. He also compares it with any known monthly bill, since a gap usually points to multi-turn history growth that a single-turn count missed.